Over several months, a backend engineer has tuned his coding assistant with shortcuts and automatic steps, and two colleagues keep asking him for a copy of the setup. His situation is the one Anthropic gave as its reason for building Claude Code plugins. Slash commands, agents, MCP servers, and hooks are extension points, meaning ways to customize Claude Code. Anthropic said in its October 9, 2025 announcement that, as it rolled these out, it saw users build increasingly powerful setups that they wanted to share with teammates and the broader community. "We built plugins to make this easier," the company wrote. The engineer can package his customizations as a plugin, and his colleagues can install it with the `/plugin` command.